**Q: We already control costs in Claude Enterprise by giving everyone one default model. Why did Anthropic bother building a model router?**

Anthropic's reasoning, given when it launched the router (called Auto) in beta on December 14, 2026, was that people use Claude for everything from fixing grammar to building a strategic plan, and it isn't always clear which model to choose. Some organizations manage cost by setting one default model or limiting access to frontier models, but Anthropic said this can also keep employees from a more capable model when their work calls for one. The router is designed to send complex work to a more capable model and keep simple work from using more than it needs, so team members don't have to choose a model for every chat.